An audit trail of tool permission decisions in Claude Managed Agents records a `type` and a `reason_code` for each evaluated call. Either may hold a value the client has never seen, so handlers act on the values they know and let the rest pass through instead of failing. This TypeScript snippet captures the data for MCP tool calls:

```ts
if (event.type === 'agent.mcp_tool_use') {
  console.log(JSON.stringify(event.evaluation))
}
```

The object to log is `event.evaluation`.